**One agent, three context problems**

An agent on `claude-sonnet-4-6` reviews model organisms for aging research in the Claude Cookbook's March 20, 2026 context engineering notebook. Reading eight ~40K-token reviews yields about 320K tokens, enough for context rot (worse recall as context grows) to degrade performance; because most is re-readable, that is a job for tool-result clearing. Its commentary and the user's follow-up questions build into a long dialogue, which calls for compaction. A Session 1 finding, such as killifish being the shortest-lived vertebrate (4-6 months), should carry into Session 2, and that need points to the Claude API's memory tool.